**Factor-by-factor scoring in `/employment-legal:worker-classification`**

The worker-classification skill belongs to the employment-legal plugin in Anthropic's claude-for-legal GitHub repository and is invoked as `/employment-legal:worker-classification`. Its Step 3 instructs Claude to take every classification test found through research and apply it to the facts gathered at intake about the proposed engagement. Each factor or prong receives its own explicit score, and summarizing is not allowed. The stated reason is that "The attorney needs to see which factors are clean and which are problems." The skill file supplies only a layout, so the factors themselves must be drawn from the researched test.